**Q: I'm going on vacation. Do I have to delete my Claude scheduled tasks and remake them later, or can I put them on hold?**

Pause them instead, then resume them when you're back. Click "Scheduled" in Claude's left sidebar to open the **Scheduled tasks** page, which lists every scheduled task you've created. From there you can pause, resume, or delete a task, run one on demand, and review upcoming and past runs, which you can do on any surface. Clicking into a task lets you edit its instructions, cadence, or approval mode (on the web and in Claude Desktop, if your account has modes to choose from).